A finance partner asks Andre, a capacity planner at a telecom company, how much traffic one gateway container can take before developers start waiting. His monitoring reports requests per second, while the gateway's ceiling is a count of simultaneous requests.

For Claude apps gateway, a simple division links the two. A replica, one running copy of the gateway, fills its concurrent upstream request limit at a request rate of about the limit divided by the average number of seconds a request stays open. If requests stay open for 10 seconds on average, a replica at the default limit of 256 fills it at about 26 requests a second.

Andre should measure the open time through to the end of each response, because a streaming response counts against the limit until the stream ends.